**Keeping adversarial test content out of demo and catalog data**

An adversarial eval of a shopping or merchant agent uses poisoned third-party content: listings, reviews, and messages. Such content should stay outside the demo data and the catalog data. Its place is in eval fixtures, which get merged in for a run. Anthropic's anthropics/commerce-agents repository states this as the first of two adversarial-eval rules, in the commerce-builder plugin's skill named commerce-trust-safety.